A recipe assistant that wants answers traced back to its recipe texts opts in one document at a time. In the Claude API C# SDK, citing is configured on the document block itself: every `DocumentBlockParam` to be cited gets its `Citations` property set to a `CitationsConfigParam` whose `Enabled` is `true`.

```csharp
new DocumentBlockParam
{
    Source = new PlainTextSource("Bake the bread for 40 minutes."),
    Title = "Bread",
    Citations = new CitationsConfigParam { Enabled = true },
},
new DocumentBlockParam
{
    Source = new PlainTextSource("Simmer the soup for 25 minutes."),
    Title = "Soup",
    Citations = new CitationsConfigParam { Enabled = true },
},
```